`zva_report:read:admin` is a classic Zoom OAuth scope in the Report category, described as "View zva engagements". The scopes reference bundled with the Zoom plugin's oauth skill in anthropics/knowledge-work-plugins associates five APIs with it: Get ZVA transcripts, Get ZVA variable details, Get ZVA query details, Get ZVA Surveys and Get ZVA engagements. Each of the five is a Get operation on ZVA data.